**`client.messages.batches`: create, retrieve and list (Anthropic TypeScript SDK)**

`client.messages.batches` is the namespace for message batches in the Anthropic TypeScript SDK. Its `create` method sends POST /v1/messages/batches and returns a `MessageBatch`. Its `retrieve` method takes the batch ID first, sends GET /v1/messages/batches/{message_batch_id}, and also returns a `MessageBatch`. The `list` method sends GET /v1/messages/batches and returns a different type, `MessageBatchesPage`.

```ts
client.messages.batches.create({ ...params })                   // -> MessageBatch
client.messages.batches.retrieve(messageBatchID, { ...params }) // -> MessageBatch
client.messages.batches.list({ ...params })                     // -> MessageBatchesPage
```